Priya, a backend developer, had typed only a few short messages into Claude Code while fixing a login bug. She assumed that Claude was keeping track of little more than the lines she could scroll through on screen.

What Claude actually works from is Claude Code's context window, which holds everything Claude knows about the session. Her instructions are in it, and so are the files Claude reads, Claude's own responses, and content that never appears in the terminal. The visible conversation is therefore a poor guide to how much the session contains.

An illustrative example session shows the gap. The first prompt takes 45 tokens, reading `src/api/auth.ts` takes 2,400, and the system prompt takes 4,200. Priya's real counts will differ, because they vary with CLAUDE.md size, MCP servers and file lengths.